**Pre-write checks for the short Operations page**

The pre-write checks run before the morning-plant-pulse short Operations page (Claude for Manufacturing plugin) is written. They cover:

- no new numbers: each printed number is a figures row, and the page carries the row id
- no draft wording
- the assumed zone named when there is no plant profile
- the safety label, the lockout trigger and the four-sentence cap
- the decision order
- the Month view on the last day equal to the full page's month
- the Provisional label in every view a normalization touched